**I'm new to this. I run `ant beta:worker poll` for my self-hosted Managed Agents environment and attached a memory store, but it doesn't appear. What did I miss?**

The `ant` CLI worker doesn't mount memory stores. On a self-hosted environment in Claude Managed Agents, where tool execution happens in your own container, memory store support comes from `EnvironmentWorker`, the SDK helper that polls for work and runs tools. It is the piece that downloads each store to `/mnt/memory/<store-name>/` and keeps it synced. Switch your worker to the Python, TypeScript or Go `EnvironmentWorker`. In Python the import is:

```python
from anthropic.lib.environments import EnvironmentWorker
```

The C#, Java, PHP, Ruby and Rust SDKs are not alternatives here, because they don't offer self-hosted memory store support.